**Why a search may be refused before it starts**

A search root can exist and still fail to open; Claude Code then refuses the search and quotes the operating system's error code in parentheses, as in `it could not be opened (EACCES) — it is unreadable, or is being replaced concurrently.` A `Read` deny rule, a permission rule that blocks reading, can also name a path running through a symlink. If the link shifts while Claude Code sets up the search, the refusal is `a path one of its Read deny rules is written through changed while the search was being prepared. Retry.`